**Q: Claude gave me lots of advice in the use-cases lesson. What do I do with it now? And whatever I type into the lesson is safe for good, right?**

Don't count on that. In "Come up with starting use cases for AI", a lesson of the Claude Academy course AI Fluency for Scientists (beta), you read Claude's advice and then sum up your own answer in two lines: what you want AI to help with, and what you will keep. You save the two lines in the lesson, but you should also keep a copy in case you sign out or change browsers. You will need them later in the course to choose experiments.